A software testing service has an agent that runs a vendor's command-line tool in its sandbox. The tool calls Claude with a key from the vendor's own organization, and the call is built into the tool, so the developer can't pull it out and run it elsewhere.

The agent uses Claude Managed Agents (beta) with `limited` networking, where the Claude API rejects some sandbox calls made with another organization's key. Moving the call out of the sandbox is the main fix. When that isn't possible, the alternative to check is whether the organization that owns the credential can be trusted.

Trust helps because API keys and access tokens from trusted organizations don't count as another organization's, unless the call triggers a Claude Code routine. It changes only how the key is classified: some calls, such as deleting a memory store, fail with a key from any organization.